**A cloud environment's `config` in an Update Environment response**

`config`, in an example response of the Claude API's beta Update Environment method, describes a cloud environment with `type: "cloud"` and two nested objects. The `networking` object has `type: "limited"`, `allowed_hosts`, `allow_mcp_servers` and `allow_package_managers`. The `packages` object has `type: "packages"` and lists for `apt`, `cargo`, `gem`, `go`, `npm` and `pip`.

```json
"config": {
  "networking": {
    "allow_mcp_servers": false,
    "allow_package_managers": true,
    "allowed_hosts": ["api.example.com"],
    "type": "limited"
  },
  "packages": {
    "apt": [], "cargo": [], "gem": [], "go": [], "npm": [],
    "pip": ["pandas", "numpy"],
    "type": "packages"
  },
  "type": "cloud"
}
```